Claude 101 is listed first under "Start here" in Claude Academy's "Claude for personal use" collection. It teaches how to collaborate with Claude on work that the learner cares about. Its coverage runs across the whole span of a piece of work, opening with the first message sent to Claude and ending with a result the learner is ready to share.